**Q: I'm new to agent security and the list of controls feels long. What is each one for, and can a small team drop a couple?**

Dropping any is what Anthropic's guide "Zero Trust for AI Agents" warns against: "Skip one capability and attackers exploit the gap." The guide gives each of six capabilities its own job:

- Identity enables attribution and access control.
- Observability reveals what happened.
- Behavioral monitoring detects anomalies.
- Input and output controls prevent attacks at boundaries.
- Integrity protections enable recovery.
- Defensive operations move at the speed of the threat.

Observability and behavioral monitoring sound similar, but the guide separates them: one shows what took place, and the other spots activity that is anomalous.